**Q: I tweaked the planner agent in the Console, and now the road trip planner's setup script prints `refusing to apply`. How do I get past it?**

That Console edit is the trigger. The road trip planner quickstart for Claude Managed Agents records the IDs of its resources in `claude-lock.json`, and `./agents/setup.sh` prints `refusing to apply` when one of those resources was changed, archived, or deleted in the Console. The printed plan says which resource and why, so read it first. To proceed, force the apply and then re-run setup:

```bash
ant apply --force agents environments vaults
./agents/setup.sh
```

Be aware of what `--force` does: it overwrites the edit you made in the Console, or it creates a replacement resource.